**Making Claude Code use one's own Context7 plan**

To have the Context7 documentation plugin run under a personal plan, a user puts their Context7 API key in the environment before starting Claude Code. A line in `~/.zshrc` or `~/.bashrc` is one way to do it:

```bash
export CONTEXT7_API_KEY="your-api-key"
```

Two steps follow: restarting Claude Code, and then verifying usage in the Context7 dashboard. The key is picked up automatically by the plugin's MCP server configuration, which looks for the variable named `CONTEXT7_API_KEY`.